Every night, a scheduled job on Diego's workstation has a coding assistant summarize failing tests. One morning there's no summary. Diego is puzzled, because his own cloud provider account is configured on that machine and he assumed it would serve as a backup.

The job runs Claude Code under Diego's sign-in to an organization managed from the Enterprise Admin Console. That sign-in lasts up to about a month. After it ends, Claude Code doesn't switch to the developer's own cloud provider account. It also doesn't switch to a provider or key in managed settings that name the organization. On those computers, too, it doesn't start.

A scheduled job or CI job running under a developer's sign-in therefore can't start Claude Code once that sign-in has ended. To renew it, Diego runs `claude auth login` in his terminal and selects the organization.